Kenji, a neuroscientist, asks an AI how to improve his imaging experiments and gets advice that could apply to any lab in the world. The next day he opens a new session and gets the same bland list. The Claude Academy course AI Fluency for Scientists (beta) explains the symptom: AIs tend toward generic answers when they lack context about a person's work. The missing context is his research, his methods and his goals. The part titled "Give AI the context and goals it needs" shows what an AI must know to be helpful and how to make that information persist between sessions. Kenji would end it with an AI that already knows his work, plus five experiments to try.